**Permitting dependencies from another marketplace in Claude Code**

Sometimes a Claude Code plugin depends on a plugin that a different marketplace offers. The maintainer says which marketplaces' plugins may be installed as dependencies by listing those marketplace names at the top level of `marketplace.json`. The list is an array of strings under the key `allowCrossMarketplaceDependenciesOn`. In this fragment, plugins from the marketplaces named `team-base` and `shared-tools` are allowed as dependencies:

```json
"allowCrossMarketplaceDependenciesOn": ["team-base", "shared-tools"]
```